**Suppose an organization that is HIPAA-enabled copies the standard thinking titles request for the Claude Messages API. What has to change before it works?**

Two things, and the result is a request without titles. Thinking titles, the beta status lines that stream while Claude reasons, aren't eligible for HIPAA readiness, so a HIPAA-enabled organization can't use them.

First, remove the `thinking-display-titles-2026-12-01` beta header. For such an organization, any request that sends this header returns a 400 error, whatever else the request contains.

Second, change `thinking.display` to a value other than `"titles"`. Dropping only the header isn't enough, because `"titles"` without its beta header is itself rejected with a 400 error.